# Rollout checklist: a fleet baseline for Claude Code

Before deploying Claude Code widely, decide the four items below and record each in managed settings, the policy that administrators deliver from the Claude admin console, an MDM (mobile device management) system, or a file on disk.

**1. Which versions may run?**
- `minimumVersion` is a floor for auto-update: it prevents the updater from installing anything below an org-wide minimum.
- `requiredMinimumVersion` and `requiredMaximumVersion` define an approved range. Claude Code refuses to start when the running version falls outside it.

**2. Which models, and how much effort?**
- `availableModels` filters the models shown in the picker.
- `enforceAvailableModels`, added alongside it, also constrains the default model that Claude Code selects automatically.
- `maxEffortLevel` caps the effort level, either for every model or per model, and works on every provider.

**3. Is agent view allowed?**
- `disableAgentView` turns off `claude agents`, `--bg`, `/background`, and the on-demand supervisor.
- `processWrapper` is the alternative when background processes have to start through a corporate launcher. It prefixes the background-agent supervisor, its workers, and the other covered background processes with that launcher, so agent view doesn't need to be turned off.

**4. Is Anthropic-bound telemetry sent?**
- To turn off usage metrics, error reports, and surveys on every device, set `CLAUDE_CODE_DISABLE_NONESSENTIAL_TRAFFIC` to `1` under the `env` key.

```json
{
  "env": {
    "CLAUDE_CODE_DISABLE_NONESSENTIAL_TRAFFIC": "1"
  }
}
```

Per-category variables also exist for organizations that want to switch off individual categories.